Three regional workspaces are planned for a boat-charter booking site, and its platform developer wants to tell Anthropic about the company's own AWS KMS key from a Python script before any workspace uses it.

On Claude Platform this is a customer-managed encryption key (CMEK). The Admin API, which manages the Anthropic organization itself, handles these keys under `client.beta.organization.external_keys` in Python SDK releases from August 26, 2026 on. Registration takes a display name, a geo and a provider config that holds the key's ARN:

```python
key = client.beta.organization.external_keys.create(
    display_name="prod-key", geo="us",
    provider_config={"type": "aws", "kms_arn": "arn:aws:kms:..."},
)
```

The returned `key.id` feeds the next steps, which are validating the key and attaching it to a workspace. One exception matters: on Claude Platform on AWS the client differs, so this form of the call does not apply there.